A technical program manager has just linked her work history to Claude and is staring at an empty prompt, unsure what kinds of questions are worth asking.

The listing for the Find Your Great connector on the Claude marketplace supplies five sample prompts. Find Your Great keeps a record of what a person worked on, decided and changed, and the connector lets Claude read it. The examples are:

- "What did I work on this week?"
- "How are my evaluation scores trending?"
- "Draft an impact update for my manager covering the last two weeks."
- "What decisions did I make on the authentication project, and why?"
- "Where did my time actually go last quarter?"

They range from one week to a full quarter and cover recall, score trends, drafting, past reasoning and time spent. With a one-on-one approaching, she could start with the third.